**My batch job marks a task done whenever the managed session goes idle. A few "done" tasks turned out to be ones the model declined. What should I be checking?**

Look at why the session stopped. On a `session.status_idle` event in Claude Managed Agents (beta), count the turn as refused when either `stop_details` or `stop_reason` has the type `refusal`. Check both fields. Java and PHP name them `stopDetails` and `stopReason`, while C# and Go use `StopDetails` and `StopReason`. In Python:

```python
if event.type == "session.status_idle":
    refused = any(
        field and field.type == "refusal"
        for field in (event.stop_details, event.stop_reason)
    )
```

This check has a limit: a refusal that gives no details can look like an ordinary end of turn. Add refusal handling before you move the agent to a new model.